**Where's the list of Google Cloud regions I can use for customer-owned storage? And does picking one move Anthropic's processing there as well?**

Open the **Connect storage** dialog in the Claude Console and look at its **Google Cloud region** list. Every region in it is allowed for an Enterprise Frontier Safeguards bucket (the program is in beta). It must be a single region, since dual-regions and multi-regions aren't supported.

On the second question, no. The region you choose tells your cloud provider where to keep the objects in the bucket. Model inference keeps running where it ran before, and the place where Anthropic processes your data stays the same too.